**Everything EFS puts in our bucket is sealed in Anthropic's format anyway, right? So permissions on it can be loose?**

No, that describes only Sealed Safety Data. Enterprise Frontier Safeguards (EFS, in beta) also produces Transcripts, and Anthropic writes those in a form that your team can read: they are readable copies of your prompts and responses.

Their scope can also be wider than you expect. Transcripts might include requests that never lead to a Safety Case, the kind of case your team reviews. Someone with read access to Transcripts could therefore see traffic unrelated to any case.

Plan who can read the bucket that you select under **Safety Case and Transcript storage**. If the same bucket also holds Sealed Safety Data, base that plan on the readable Transcripts in it.